New experimental data and fresh insights keep arriving during a research project, so internal models need refining as the work goes on. A cycle in which humans and AI generate hypotheses, call tools to seek information, carry out research objectives, and refine those models is supported continuously by ToolUniverse. Claude Desktop App users reach it through the ToolUniverse desktop extension for Claude.